On Claude in Microsoft Foundry, adding a geography to the request body is not how US-only inference is obtained, since the `inference_geo` parameter does not apply on that platform. For a deployment hosted on Azure, the deployment type can provide it instead. The type that holds inference within the United States is called US Data Zone Standard.